**Is there a Claude API call that returns details about my own organization?**

Yes. The endpoint you want is called Get Current Organization, and you reach it with `GET /v1/organizations/me`. It retrieves information about whichever organization is associated with the API key that authenticates the request. The answer depends on the key you send.

```bash
curl https://api.anthropic.com/v1/organizations/me \
    -H 'anthropic-version: 2026-10-21' \
    -H "Authorization: Bearer $ANTHROPIC_API_KEY"
```

The HTTP method is GET. Anthropic lists this endpoint among the beta endpoints of the Claude API reference, and its return type is a `BetaOrganization` object.